Six skills cover outreach work in one Claude marketplace plugin. Finding prospects falls to build-targeted-lead-list, researching companies to ai-research-builder, whole emails to ai-message-builder and single personalized lines to ai-snippet-builder. Comparing approaches to a buyer is the job of campaign-angle-finder, while campaign-performance-analyzer locates where a campaign loses prospects. All six come with the Enginy plugin.